Changing a Managed Agents session through Google Cloud (Anthropic managed) takes a project, a workspace ID and a session ID, all placed in one address on `claude.googleapis.com`. With those values in shell variables, curl is pointed here:

```bash
curl https://claude.googleapis.com/v1/projects/$ANTHROPIC_GOOGLE_CLOUD_PROJECT/locations/global/workspaces/$ANTHROPIC_GOOGLE_CLOUD_WORKSPACE_ID/invoke/v1/sessions/$SESSION_ID
```

Headers and a JSON body still need to be added. This URL is how the beta Update Session operation, `POST /v1/sessions/{session_id}`, is reached on Google Cloud.